`acceptEdits` is a Claude Code permission mode, meaning a setting for what Claude can do in a session without a prompt. On your computer, it lets Claude perform reads, file edits, and common filesystem commands such as `mkdir`, `touch`, `mv`, and `cp` without asking you first. The mode is best for iterating on code that you are reviewing.